`product_surface` is the field of a Claude Compliance API local session, returned by `GET /v1/compliance/apps/sessions/local`, that names the product the session ran in. Its values include `cowork` for Cowork in Claude Desktop on the user's machine, `claude_code` for Claude Code, `claude_science` for Claude Science, and `claude_in_chrome` for the built-in chat of the Claude in Chrome browser extension. The field is `null` when the surface was not recorded. New values appear as coverage expands, so clients should treat any unrecognized value as opaque.